**When auto memory won't turn back on in Claude Code**

Seeing `off · can't be turned on here; use a session started outside Claude Code` means auto memory, the notes Claude keeps across sessions, is off and the current session can't restore it. You are either in a background session or in one launched by another Claude Code session, as happens when Claude calls `claude` from its Bash tool. Such sessions permit switching off only. Start a session yourself from the terminal:

```bash
claude
```

Then open `/memory` there and flip the auto memory toggle.